A consultant on a Pro plan notices that she now hits her weekly cap days earlier than before, although she types no more than she used to. The change began when her Claude Duet invitation arrived. During the research preview, Claude Duet is included with Pro, Max, and Ultra plans at no extra cost, but it draws on the plan's existing usage limits: any five-hour session limit and the weekly limits. It consumes them at the same rate as chats in Claude.

The part she missed is background work. The morning brief, in which Claude Duet looks across her email and calendar, and its check-ins count toward those limits too. For that reason she may reach them sooner than she would with chat alone.